Keeping your data and Anthropic's access intact on a Google Cloud bucket for Enterprise Frontier Safeguards (beta) customer-owned storage places limits on how you use Terraform. Never target a grant with `terraform apply -replace=...`, and never run `terraform taint` against one. A further limit concerns the setup file that the Claude Console supplied, `customer-bucket-setup-gcs.tf`: leave `prevent_destroy` in it.